**Q: If the inbox-manager skill writes replies without being asked, why doesn't it just send them too? That seems like the bigger time saver.**

The skill treats drafting and sending differently on purpose. In Anthropic's Small Business plugin, the inbox-manager skill ends its email digest with an approval prompt asking whether to send all drafts or review them one at a time. Its instruction to Claude is "Never send before the answer."

The reasoning has two halves. Drafting is automatic because it saves the hour of writing. Sending is not automatic because every reply carries the business owner's name and becomes a commitment that they will be held to. The drafts wait until the owner has answered the prompt.